An explicit `cache_control` breakpoint in Claude API prompt caching is a marker the developer places to cache a chosen prefix. It is the right choice when many independent conversations share a static prefix, or when layers of the prefix change at different rates, because automatic caching only amortizes its cost inside one conversation. In a worked example from Anthropic's cookbook, one explicit breakpoint on the static system prefix roughly halved cost per task across a queue of independent tasks.